**Isn't `high` the default effort on every recent Claude Opus model? A teammate says our Go service on Opus 5.5 is running at something lower.**

Your teammate is right if the service never sets effort. The default is not shared across versions:

| Model | Default effort |
|---|---|
| Claude Opus 5.6 | `medium` |
| Claude Sonnet 5.6 | `medium` |
| Claude Opus 5.5 | `medium` |
| Claude Opus 5 | `high` |

Effort is the Claude API parameter for cost-quality control, and on Claude Opus 5.6, Claude Sonnet 5.6 and Claude Opus 5.5, where thinking is always on, it governs thinking depth. If you want `high` on Claude Opus 5.5, request it explicitly. In the Anthropic Go SDK that means setting `Effort` under `OutputConfig`.